A chat command at a ceramics manufacturer should answer "how's my Claude budget?" in one sentence. Its developer is staring at this excerpt and wondering how to phrase it:

```json
{
  "amount": "50000",
  "currency": "USD",
  "period": "monthly",
  "source": { "type": "seat_tier", "seat_tier": "enterprise_standard" },
  "spend_limit_id": "spl_01XyZaBcDeFgHiJkLmNoPq",
  "period_to_date_spend": "31402.5"
}
```

It comes from `GET /v1/organizations/spend_limits/effective` in the Spend Limits API, which is available to Claude Enterprise organizations only. Money is given in cents for USD, so `"50000"` is a $500.00 monthly limit and `"31402.5"` is about $314.03 spent so far this month. The `source` field names the level that the limit was resolved from, here the member's seat tier, `enterprise_standard`, and not a per-user override. A fair reply is "You've used about $314.03 of the $500.00 that comes with your seat tier." The `spend_limit_id` can be inspected with `GET /v1/organizations/spend_limits/{spend_limit_id}`.